**Connecting the Claude Office add-in to customer-hosted MCP servers**

An organization that hosts its own MCP servers can have the Claude Office add-in connect straight to them. Every server is described by a `url` and a `label`, with optional `headers` and `discover` fields. Supplying `headers` selects static authentication, and leaving the field off starts OAuth discovery. Other config keys can be reused inside `url` and `headers` with `{{gateway_url}}`-style templates, as this entry does:

```json
{"url":"{{gateway_url}}/deepwiki/mcp","label":"DeepWiki","headers":{"Authorization":"Bearer {{gateway_token}}"}}
```

Entries like it are collected in a JSON array and assigned to the manifest key `mcp_servers`.